**Q: My Zoom token request to `/oauth/token` comes back as a 404 HTML page. What URLs should I be using?**

Zoom's OAuth authorize URL is `https://zoom.us/oauth/authorize`, and its token URL is `https://zoom.us/oauth/token`. The Zoom plugin's `build-zoom-team-chat-app` skill includes both in what it calls an OAuth endpoint sanity check, and it addresses your symptom directly: if `/oauth/token` returns a 404 or HTML, use `https://zoom.us/oauth/token`. Both OAuth URLs are on `zoom.us`, while the chat message endpoints the skill lists, such as `https://api.zoom.us/v2/im/chat/messages`, are on `api.zoom.us`. For other authentication errors, the skill points to `troubleshooting/oauth-issues.md`.